Marta runs the platform team at a logistics company. On Monday a colleague tells her that somebody edited the settings that govern their Claude Code sessions over the weekend, and nobody remembers which settings were touched.

Anthropic's Compliance API can narrow this down. Its activity feed records an edit to a Claude Code agent proxy profile, the policy applied to Claude Code sessions in the scopes it is bound to, as `ccr_agent_proxy_profile_updated`:

```
GET /v1/compliance/activities?activity_types[]=ccr_agent_proxy_profile_updated
```

Each such activity can carry `updated_fields`, an array with the names of the configuration fields included in the update, for example `"display_name"` or `"github_installation_permissions"`. Marta matches `profile_id` to her profile and reads the names to see what the edit covered. The array is optional, so her script should handle an activity that lacks it.